**Q: I copied my `Rules.Workspaces.Add` call in Go, renamed it to `Remove`, changed the params type and kept the rule ID as the second argument. It compiles, so is it correct?**

No. In the Anthropic Go SDK, the string argument of `client.Organization.Federation.Rules.Workspaces.Remove` is the workspace ID. `List` and `Add` on the same service take the federation rule ID in that position, and since both IDs are strings, the compiler can't catch the mix-up.

```go
// client is your SDK client; ctx is a context.Context.
var body anthropic.OrganizationFederationRuleWorkspaceRemoveParams // fill in before calling
resp, err := client.Organization.Federation.Rules.Workspaces.Remove(ctx, workspaceID, body)
```

The request is DELETE /v1/organizations/federation_rules/{federation_rule_id}/workspaces/{workspace_id}. Although the path contains both IDs, the rule ID has no positional argument; the only other argument after the workspace ID is the params value. The result is a `*anthropic.OrganizationFederationRuleWorkspaceRemoveResponse`.